# From failure to exception: three stages in the Anthropic Ruby SDK

When a Claude API request made through the Anthropic Ruby SDK goes wrong, the outcome can be understood as three questions answered in order.

**Is another attempt warranted?** A response may answer this directly with an `x-should-retry` header set to `true` or `false`, and the SDK obeys that header rather than the status code. Otherwise the default list applies: 408 Request Timeout, 409 Conflict, 429 Too Many Requests and every 5xx server error are retried, as are connection errors and timeouts. By default there are up to two retries.

**How long is the pause?** The `retry-after` response header states the wait between attempts. If it is missing, the SDK falls back on a short exponential backoff, in which waits grow from one attempt to the next. The two headers have separate jobs: `x-should-retry` settles whether, and `retry-after` settles when.

**What does the application see?** A failure that reaches application code is raised as a subclass of `Anthropic::Errors::APIError`. That family covers error responses with a 4xx or 5xx status as well as cases where the SDK cannot connect to the API at all. For connection trouble, `Anthropic::Errors::APIConnectionError` and its subclass `APITimeoutError` keep the underlying exception in `cause`:

```ruby
anthropic = Anthropic::Client.new
begin
  anthropic.messages.create(
    max_tokens: 1024,
    messages: [{role: "user", content: "Hello, Claude"}],
    model: :"claude-opus-5-6"
  )
rescue Anthropic::Errors::APIConnectionError => e
  warn "Connection failed or timed out: #{e.cause.inspect}"
rescue Anthropic::Errors::APIError => e
  warn "API error: #{e.class}"
end
```

The first clause also catches timeouts, because `APITimeoutError` inherits from `APIConnectionError`.